**Old policies persist through a reinstall, so limit the values edits**

Old policies stay in place when the sandbox Helm chart of self-hosted Claude Managed Agents is reinstalled to recover from GKE dropping Agent Sandbox `v1alpha1`. For that reason, `egress` and `gke` settings in the environment's sandbox values file should be left as they are, with a single exception. Image settings need a look too: `image.tag` or `image.references`, where present, has to agree with the release that the server runs. The one `gke` value to delete, if it was set, is `gke.sandboxAPIVersion`.